**Scrolling to the card that needs a decision**

Halfway through renaming a batch of product photos, the agent for an online ceramics shop goes quiet. Its developer, watching in the browser, sees the session's badge read **Idle** and reaches for the message box to type "continue."

First she should look at the latest tool call. In the console of a self-hosted Claude Managed Agents server (the webpage that the server serves at the same address as its API), a tool call that waits for the user shows two buttons on its card: **Approve** and **Deny**. While the call waits, the session's badge says **Idle**.

In her session, the card for the rename command shows both buttons. She reads the call and clicks **Approve** or **Deny** to give the agent her answer.